totalVI, MultiVI and PeakVI make up the multi-modal branch of the decision tree in the scvi-tools skill, part of Anthropic's bio-research plugin. totalVI is for CITE-seq, which combines RNA and protein (`references/citeseq_totalvi.md`). MultiVI is for multiome data, which combines RNA and ATAC (`references/multiome_multivi.md`). PeakVI is for scATAC-seq on its own (`references/atac_peakvi.md`).